A group of skills, commands, workflows, and skills and prompts from MCP servers started loading again in Claude Code 2.1.283, released September 25, 2026. They shared a name that the previous version, 2.1.282, had reserved, and 2.1.283 undid the reservation. That name was `claude-ai`, and the same change left `Skill(claude-ai:*)` as an ordinary prefix rule.